Structured outputs, the Claude Platform feature that makes a response follow a JSON schema sent with the request, is suited to data extraction. It turns unstructured text into fields that application code can read. With an invoice as the input, for instance, one request to a supported model such as `claude-opus-5-6` can extract the invoice number, date, customer name, line items and total.